**Q: Our harness treats a turn with no tool call as "task complete" and cancels background jobs. Is that still safe now that we answer slow tools with `status: "running"`?**

It isn't. With async tools on the Claude Messages API, Claude can end its turn while a call is still running: it has something to tell the user, so it says it and calls no tool. That is normal and doesn't end the work. The call stays running until its final result is in `messages`.

Let the job finish, then deliver its result in a new `user` message, using the original call's ID:

```json
{ "role": "user", "content": [
  { "type": "tool_result", "tool_use_id": "toolu_01", "content": "227 passed, 1 failed: test_login" }
] }
```

The API doesn't report running calls, so check your own list before declaring the task complete.